The help text for a marathon-training app says, "Your workout file disappears the moment the chart is drawn." The developer wrote that line on the assumption that the sandbox where Claude crunches pace data is wiped as soon as each request ends.

That assumption needs correcting. The feature in use is the code execution tool on Claude Platform, which has Claude run Bash commands and work with files in a sandboxed container. Data in that container is retained for up to 30 days. The tool is not eligible for zero data retention (ZDR). An accurate version of the help text describes a retention window of up to 30 days for container data, and it makes no ZDR claim for any request that relies on the code execution tool.